**`spring.main.bannerMode` and `logging.pattern.console` in the Java MCP server**

`spring.main.bannerMode` and `logging.pattern.console` are the two application properties set for the Spring AI Java weather server, a STDIO-based Model Context Protocol (MCP) server. The banner mode is set to `off`, and the console logging pattern is left with an empty value. In `application.properties` the configuration reads:

```properties
spring.main.bannerMode=off
logging.pattern.console=
```

Projects that use `application.yml` spell the banner key `banner-mode` under `spring.main`. Spring AI's Server Configuration Properties reference covers all other available properties.